**Q: What problem were the people behind Biomni trying to solve when they built it?**

The Stanford researchers who created Biomni saw their colleagues spending 80% of their time on repetitive tasks: searching literature, preprocessing data and adapting protocols. Meanwhile, critical insights stayed buried in unexplored datasets because humans couldn't process the volume. Anthropic's case study on Biomni notes that a single genomics experiment can produce thousands of files and that literature searches span millions of papers across dozens of subspecialties. The researchers concluded that incremental improvements were not enough and that the field needed an AI agent able to handle the full spectrum of research tasks autonomously. Biomni, which runs on Claude, is the agent they built.